**Three of our services use `output_format` for structured outputs with Claude Opus 4.1. Which will break on Claude Opus 5.6?**

It depends on how each service sends the parameter, which is deprecated in favor of `output_config.format`:

- **In the request body:** The API returns a 400 error unless you add the `structured-outputs-2025-11-13` beta header.
- **As a schema dictionary in the Python SDK, v1.0 and later:** The SDK raises a `TypeError`.
- **As a Pydantic model passed to `parse()` or `stream()`:** The call works unchanged and needs no beta header, because the SDK sends it as `output_config`.

To migrate, move the value to `output_config.format`. The same guidance applies to code coming from Claude Opus 4.5.